**`custom_id` values built with `enumerate` for the Message Batches API**

`custom_id` labels each request in a Claude message batch, and every result of the batch carries the same label as `result.custom_id`. The Claude Cookbook's Python batch processing tutorial (October 8, 2024) generates these labels in a list comprehension over `enumerate(questions)`. The index `i` goes into `f"question-{i}"`, so the requests are named `question-0`, `question-1` and so on, each with its own ID.

```python
MODEL_NAME = "claude-sonnet-5-5"
questions = [
    "How do solar panels convert sunlight into electricity?",
    "What's the difference between mutual funds and ETFs?",
]
batch_requests = [
    {
        "custom_id": f"question-{i}",
        "params": {
            "model": MODEL_NAME,
            "max_tokens": 1024,
            "messages": [{"role": "user", "content": question}],
        },
    }
    for i, question in enumerate(questions)
]
```